**Querying Botify's warehouse for SEO and GEO work**

Crawl, logs, Search Console and AI visibility data in Botify's data warehouse can be queried from Claude and applied to search engine optimization (SEO) and Generative Engine Optimization (GEO). The query language is BigQuery Standard SQL. Access runs through the `tables_*` tools provided by Botify MCP, which connects AI assistants to Botify. In the Botify plugin listed in the Claude marketplace, the skill responsible for this work is `botify-tables-sql`.